Moving a foreground Claude Code conversation into the background once took two key presses, a footer hint and a confirmation. Version 2.1.196 reduced that to one press of `←`. A later release, v2.1.199, made the new row in the research-preview agent view keep the color that the session had through `/color`. That carry-over applied to both ways of backgrounding, the `←` key and the `/background` command.